Grace Gill administers Claude Code for a team that reaches Claude through Amazon Bedrock. Her developers use auto mode, and she wants to know which classifier it relies on and how to switch if her team prefers the platform's own.

Claude Code 2.1.273 changed auto mode on Bedrock, Vertex and Foundry to use the local classifier by default, and the changelog marked that default as holding "for now". The server-side classifier offered by the platform remained available as an opt-in. To use it, Grace sets one environment variable for her developers:

```bash
export CLAUDE_CODE_AUTO_MODE_SERVER=1
```

On 2.1.273, leaving the variable unset keeps auto mode on the local classifier, and setting it to `1` moves auto mode to the platform's server-side classifier. The same choice applies to teams on Vertex and Foundry.